To find Claude in Chrome examples on Claude Academy, a reader opens academy.claude.com/use-cases and looks past the two groups named after products, Claude.ai and Claude Cowork. Examples like "Compare products across sites" and "Organize files in Google Drive" sit in the remaining group, which carries the heading "More ways to use Claude".